An admin for a construction firm's bid-estimating tool signs in to the Verification Portal at portal.anthropic.com, expecting to accept the terms for Enterprise Frontier Safeguards (EFS), which is in beta on Claude Platform. The **Enterprise Frontier Safeguards** card shows a different button, and he can't tell whether a colleague already started the process.

The label answers that question. **Apply** means that the company needs to apply for EFS, since only eligible organizations approved by Anthropic can get it. **View** means that an application from the company already exists, and the next step is to wait for the decision. If neither label explains the missing access, or if he can't sign in to the portal at all, he asks the Anthropic account team or contacts support.